**Briefing: Reported Results of Claude at Palo Alto Networks**

**Subject.** Palo Alto Networks runs Claude on Google Cloud for its global engineering organization. Its Claude Platform customer case study lists the company as large, North American and in the cybersecurity industry, and calls it the world's largest cybersecurity company. The stated aim is higher developer productivity with the company's stringent security standards maintained. The models named in the case study are Claude 3.5 Haiku and Claude 3.5 Sonnet.

**Speed.** The case study reports that feature development velocity increased by 20-30%.

**Scale.** When the case study was written, 2,500 developers had been onboarded. The company was ramping up to 3,500 in the coming months, so the larger number included developers who were still to be added.

**Onboarding.** The time needed to bring a new developer up to speed fell from months to weeks, according to the case study. It credits Claude with helping newcomers understand complex codebases without extensive support from senior developers, and with helping them contribute to production code sooner.

**Pilot finding.** Junior developers who had no prior knowledge of a complex product completed integration tasks 70% faster with Claude's assistance.

**Reading the numbers.** The two percentages measure different things. The 70% figure comes from the pilot program and covers one group of developers, juniors unfamiliar with a complex product, doing one kind of work, integration tasks. The 20-30% figure concerns feature development velocity. All of these results are those reported in the case study for Palo Alto Networks' own deployment.